**An answer appears that your code never sent**

While her video-rendering function is still working on a job for the agent, Mei's colleague interrupts the session. In the event history Mei then finds a result for that job, although her worker has sent nothing. She wonders whether to finish the render and report it anyway.

She should not. In Claude Managed Agents (beta), the server is able to close a custom tool call before the client answers, and an interrupt is one example of when it does. The sign is a result for the `agent.custom_tool_use` event's id that the client did not send, showing up on the thread that made the call.

From that point the call is finished. Mei's worker must stop the tool if it is running, must not start it if it was still queued, and must send nothing further for that id. This can happen whether or not the event had `evaluated_permission`.